**Q: I've got a runner-up I really like, but I'm interviewing two others first. What do I tell her in the meantime?**

Anthropic's Small Business plugin covers this in its hiring-screener skill with a "hold" message, meant for strong candidates who are not first in line. It tells her that she is still under consideration, roughly where things stand, and a specific date by which she will hear. The skill's example says "I'm talking to a couple of people this week and will know by Friday Aug 8."

According to the skill, that date is the whole value of the message. It says to put the date on the calendar as part of sending the hold and to actually follow up then, because a hold message with a broken promise is worse than no message.